**Which seller to look for when shopping for Voyage AI on AWS**

An engineer whose infrastructure already runs on AWS wants Voyage AI models for semantic search in a Claude application, as Anthropic offers no embedding model itself. The seller to look for is MongoDB, because the models are made available through MongoDB's seller profile, and MongoDB's documentation holds the instructions for deploying them. The storefront where that profile appears is AWS Marketplace.